A platform engineer named Tobias has configured the Claude Office add-in to reach models through his company's LLM gateway, using one configuration for the whole organization. Before booking time with a busy Global Admin, he wants to know whether that person needs to approve sign-in at all.

According to the consent command of the claude-for-msft-365-install plugin, Azure admin consent for Entra SSO is needed only when the add-in's manifest sets `entra_sso=1`. Gateway and Vertex setups with org-wide config don't use Entra, so they can skip this consent. Tobias checks his manifest, finds no `entra_sso=1`, and skips it.

The step also doesn't apply to an organization that sets `graph_client_id`, which points the add-in at its own Entra app. That organization manages consent directly on its own app. Deploying the Outlook manifest is a separate matter, with its own Microsoft Graph consent.